Two different questions motivate testing an Agent Skill with evals, which are checks that Claude does what is expected for a prompt. One is whether better models have made the skill less necessary. According to Anthropic, that question belongs to capability uplift skills, which fill gaps in the base model. The other is whether the skill still mirrors the real workflow faithfully, since its value depends on that match. Anthropic ties this second question to the more durable category, encoded preference skills.